**Planning ahead for a tool that only some conversations need**

A support agent on the Claude API needs a refund tool late in certain conversations. Inserting it at the front of the tools array at that moment can break the prompt cache. Include the tool in the very first request as a deferred tool, and let tool search bring it in inline. Leave at least one tool undeferred, and always leave the tool search tool undeferred; deferring everything triggers `At least one tool must have defer_loading=false`. The flag that marks the refund tool is `defer_loading: true`.